**Was the index covered when the check began?**

That question decides how an unproven event in a file of held Access Transparency events is judged. An index already under the beta transparency log's latest checkpoint should have an inclusion proof, so a wait that ends without one is a verification failure, exit status `1`. An index that stays beyond every published checkpoint throughout the wait gives exit status `3` and a later retry, with escalation if it is still uncovered a day or more later. Both rules belong to `axt-verify events FILE`.